A client that wants to check whether its copy of a memory is stale, or that needs a value for a `content_sha256` precondition on update, can hash the UTF-8 bytes of the memory's text itself with SHA-256. The local result matches the server's because no normalization happens on the server side. The server's version, a lowercase hex string of 64 characters, is what the Anthropic Terraform provider's `anthropic_beta_bedrock_memory` data source reports in its `content_sha256` attribute. A memory is a text document at a path inside a memory store.